**Is there a Claude plugin that helps me find the chip in my passport? I can't work out where to put my phone.**

Yes, the Claude marketplace lists a plugin called Superpass that is built for this question. Its listing sums it up as "Where the chip is in your passport or ID card, and how to read it with your iPhone." Superpass therefore covers two things: the location of the chip in the document, and the way to read that chip with an iPhone. It handles ID cards as well as passports. The phone that the Superpass listing names is the iPhone, so its guidance on reading the chip is aimed at that device.